**Claude Marketplace**

Claude Marketplace is the website at claude.com/marketplace. It is a place to browse plugins, connectors, partner products, and service partners. Despite the similar name, it differs from a Claude Code plugin marketplace, which is a repository or directory whose `.claude-plugin/marketplace.json` file lists plugins and where to fetch them. Claude Marketplace is not a marketplace that you add to Claude Code with `/plugin marketplace add`.